A workflow author who wants to configure Claude Code in a GitHub Actions job can either keep the configuration in a separate JSON file and point to it, or write the JSON straight into the workflow step. One input of `anthropics/claude-code-base-action` handles both cases: `settings`. Giving it `"path/to/settings.json"` uses the file, while a multi-line YAML string supplies the JSON directly:

```yaml
- name: Run Claude Code with inline settings
  uses: anthropics/claude-code-base-action@beta
  with:
    prompt: "Your prompt here"
    settings: |
      {
        "env": {
          "DEBUG": "true",
          "API_URL": "https://api.example.com"
        }
      }
    anthropic_api_key: ${{ secrets.ANTHROPIC_API_KEY }}
```